A rotated or re-signed URL for an image or document passes the Claude API's preserved-thinking prefix check on one condition: it must serve the same bytes as the URL sent earlier. The prefix check verifies that the conversation before a replayed thinking block is unchanged, and a new address for identical content does not count as a change. The allowance does not extend to a URL that serves different bytes.